The Meeting.ai connector's listing in the Claude marketplace shows sample requests for use after a Meeting.ai account is connected. One asks Claude for a briefing before a 3pm sync by finding what was decided about pricing in the previous week's update. Another reads "Summarize the decisions and action items from my last meeting". Two more ask Claude to create a slide based on the decision from the previous day's project standup meeting and to draft the follow-up email for the last client meeting, with decisions, owners and next steps.